**The Use account memory setting**

**Use account memory** is a per-project switch in Claude Desktop on third-party (3P). Turning it off keeps that one project's memory, the notes Claude saves for it, separate from the user's chats and tasks outside the project. Users reach the switch by opening the project's page and clicking the **Memory** row. It matters because, in version 20.10192.0 or later, projects share memory by default, with read-only access in each direction.